Developers who want to control cloud recording from a Windows application built on the Zoom Video SDK can look at Zoom's official sample, `VSDK_CloudRecording`, in the GitHub repository `videosdk-windows-rawdata-sample`. That sample is the one cited by a C++ walkthrough in the partner-built Zoom plugin for Claude. The walkthrough is stored in Anthropic's `knowledge-work-plugins` repository as `partner-built/zoom-plugin/skills/video-sdk/windows/examples/cloud-recording.md`.